**Claude sent a file path with trailing whitespace in a tool call. I fix it before running the tool. Which version belongs in the message history?**

The original one. With preserved thinking, the Claude API checks that everything before a replayed thinking block is unchanged, so the `tool_use.input` you send back must be exactly what you received. Your cleaned version exists only to execute the tool. In Python, with `block` as the `tool_use` block held as a dict and `run_tool` as your own function:

```python
import copy

args = copy.deepcopy(block["input"])
args["path"] = args["path"].strip()
result = run_tool(args)
# block["input"] is replayed untouched
```

Modifying `block["input"]` in place would put the normalized arguments into the history, which the API diagnoses as `tool_use_rewritten`.